**Q: The server entry is filled in and the app sign-in settings are going out to devices. What's left to do in Okta for Claude Desktop's "Auto-connect with your identity provider", and can I do it now?**

Wait until every device has the Claude Desktop sign-in settings, because this step comes last. Then, at your identity provider, take the client that users sign in to Claude Desktop with, which is the `inferenceIdpOidc` or `bootstrapOidc` client, and let it request access to the connector's service without a client secret. In Okta, you do that by registering the client as an AI agent with **Client ID only**. The switch (`oauth.enterpriseManaged`) applies to managed MCP servers in Claude Desktop 20.10192.0 or later.